At a travel booking startup, one self-hosted Claude Managed Agents server handles customer itinerary sessions. Every night, an agent on that server also fans out into many helpers that compare hotel listings. A developer's capacity spreadsheet assumes a single pool of 128 slots, with each helper taking a slot from the customer sessions.

That assumption undercounts the load. The nightly job uses dynamic workflows (beta), in which an agent writes a script that starts many agents, and the server runs the script in the background. With the default `scheduler.max_concurrent_turns`, each server runs up to 128 workflow agents at once, and those come on top of its 128 other turns. They are added to the other turns and don't replace them.

The spreadsheet therefore needs two lines per server: up to 128 workflow agents for the hotel comparison, and 128 other turns for work such as the itinerary sessions.